Once it has read a country's expansion tracker, the `expansion-update` skill in Anthropic's employment-legal plugin (claude-for-legal repository) has Claude display the project's current state. The summary gives the last-updated date, item counts by status, and the next priorities with their owners. Priorities are the open items with the earliest due dates or the highest dependency. The layout is:

```
[Country] Expansion — last updated [date]
Open: [N] | In progress: [N] | Done: [N] | Blocked: [N]

Next priorities (open items with earliest due dates or highest-dependency):
  [item] — owner: [owner]
  [item] — owner: [owner]
  [item] — owner: [owner]
```